In the orchestrator strategy for Claude models, the frontier model has three jobs: it plans, it dispatches, and it synthesizes. It runs the loop and delegates the bulk work. The strategy fits work that fans out across genuinely independent files, documents or cases, especially when there is more than one context window of it. Frontier cost scales with how hard the pieces are to coordinate.